**Three things to protect while changing the sample key on Kubernetes**

Memory store files, logs, and the encryption key are at risk when you replace the sample server API key of self-hosted Claude Managed Agents on Kubernetes. With automated sync (Argo CD, for example) off, stop clients and your workers and wait `sandbox.idleTimeout` plus 1 minute: by default 6 minutes, or 31 on 0.15.0 or earlier. Capture logs before scaling the server's Deployment to zero and up again:

```bash
kubectl -n cma-server logs -l anthropic.com/role=server --prefix --tail=-1 > incident.log
```

The encryption key shares a Secret with the API key, so alter only `CMA_SERVER__API_KEY` in `cma-server-keys` (earlier name `cma-onprem-server`). Resume sync once everything runs and the tool's source matches your deployment.